Priya builds a recipe app for iPhones on weekends. Her app already uses Apple's built-in tools for working with language models, and she wonders whether Anthropic offers a way to reach Claude from there.

It does. On June 9, 2026, Anthropic's claude.com changelog announced a new Swift package that lets developers call Claude from Apple's Foundation Models framework, the framework that an app also uses for Apple's on-device model. The changelog summarizes it this way: "A new Swift package, in beta, puts Claude behind the same API as Apple's on-device model."

For Priya, the route is to use that Swift package in her app and send requests to Claude through the Foundation Models framework. The package was announced as a beta, so she should treat it as beta software when she plans her release.